**My watchdog script creates a replacement session whenever it sees anything other than `running` or `idle`. It just fired on `rescheduling`. Was it right to? (Claude Managed Agents)**

It fired too early. A session shows `rescheduling` after a retryable error, and in that status it is ready to be picked up by the orchestration system. The lifecycle leads from there to `running`:

```
rescheduling -> running <-> idle -> terminated
```

The status your watchdog should treat as final is `terminated`, which is irreversible and leaves the session unusable. Let `rescheduling` pass, and read `session.error` events in the stream if you want details about errors, since they surface there and not as a status value.